# Meeting Minutes: Planning Our EFS Offering

**Purpose:** agree on groundwork before the company accepts the terms for offering Enterprise Frontier Safeguards (EFS) to customers on Claude Platform.

**1. Approval and ownership.** Anthropic must approve the company to offer EFS. The group noted that approval has a limit: not every approved company can offer EFS for a promptable offering. Setup is done once, by an Organization Admin, in the organization that carries customer traffic. Because some settings can't be undone, the steps will be run in order.

**2. Platform scope.** This plan covers Claude Platform only. Offering EFS on Amazon Bedrock follows its own procedure, and any other platform starts from the EFS availability information.

**3. Organizations.** A proposal to separate internal and customer traffic by workspace was withdrawn, since separate workspaces in one organization aren't enough. Internal use of Claude needs its own organization. The Verification Portal (portal.anthropic.com) can create or link it, and a link can't be reversed.

**4. Protected health information (PHI).** Two rules were read out. An organization that processes PHI doesn't get EFS. Confirming that an organization doesn't process PHI rules out HIPAA readiness for it. If any customer traffic includes PHI, a plan to split it comes before accepting the terms.

**5. Existing agreements.** A company with both a Business Associate Agreement (BAA) with Anthropic and Legacy Zero Data Retention (ZDR) uses EFS in a new organization. In that case no one confirms the current organization as PHI-free, through the portal or through the account team.

**Actions before acceptance**
- Check what the approval covers.
- Read what can block EFS for the internal organization.
- Find out whether customer traffic includes PHI.
- Find out whether both a BAA and Legacy ZDR are in place.